**`data_residency.default_inference_geo`**

`default_inference_geo`, inside the `data_residency` object of the Claude API's beta Create Workspace endpoint (`POST /v1/organizations/workspaces`), is the inference geo applied when requests omit the parameter. It accepts `"global"` or `"us"` and defaults to `"global"`. One constraint ties it to `allowed_inference_geos`, the field listing the Workspace's permitted geos: the default must be a member of that list, unless `allowed_inference_geos` is `"unrestricted"`.

```json
{
  "name": "Analytics",
  "data_residency": {
    "allowed_inference_geos": ["global", "us"],
    "default_inference_geo": "us"
  }
}
```